The finance lead at a language-learning company asks for a dashboard of Claude spending that she can slice and narrow herself. The developer's starting point is an old script that reads the legacy reports.

The Usage and Cost Analytics API of Claude Platform is the fit. It provides usage endpoints and cost endpoints, with dimensions for breaking figures down and filters for narrowing them. Requests use a beta header. Date ranges and time buckets have limits, so the dashboard's date picker must respect them. Credentials are documented per organization type and platform, and the developer selects the entry that matches the company's setup.

To convert the old script, he follows the migration table that maps the legacy reports to this API. The table, the header, the limits and notes on data freshness are at `https://platform.claude.com/docs/en/manage-claude/usage-cost-analytics-api.md`.